Dana, a museum education manager, made a deck with Claude for a new school program. Her director should only look at it, a curator should leave feedback, and her assistant should fix slides directly. She has been emailing separate copies to keep those roles apart.

The deck is a Claude artifact, an output created with Claude, and it stays private until she shares it. For designs, decks and docs, which are paid-plan features, she adds people by name or email and picks what each one can do: view, comment or edit. The director gets view, the curator comment, and the assistant edit. A doc would offer only view and edit.

Each recipient needs a Claude account to open the artifact. Dana must change sharing on desktop or web; on mobile she can ask for an artifact and open it full screen in the Artifacts tab.